Either the developer picks the block to mark for prompt caching, or the Claude Messages API picks it. Picking by hand means finding the final block of the prompt's stable prefix (its unchanging opening) and adding the marker there. Letting the API pick means setting the marker once on the request body, after which it lands on the last cacheable block. The marker in both cases is `cache_control`. This body shows the automatic form:

```json
{
  "model": "claude-opus-5-6",
  "max_tokens": 16000,
  "cache_control": {"type": "ephemeral"},
  "messages": [{"role": "user", "content": "Summarize the key points"}]
}
```